An engineer building an issue tracker is undecided on whether lookups should happen on the server or in the browser, and on how the browser should call the backend. The Canopy build plan, found at `prompts/canopy/BUILD_PLAN.md` in Anthropic's archived repository anthropics/riv2025-long-horizon-coding-agent-demo, shows one way of deciding both.

For search, the plan uses both sides. Filtering runs on the server as DynamoDB queries against GSIs (global secondary indexes, which give a table extra access patterns). Instant search runs in the client with MiniSearch, which the plan includes for the "instant search UX."

For calling the backend, Canopy, the JIRA-like app the plan describes, uses a fetch-based API client paired with React Query. React Query's role in the plan is caching and optimistic updates.